Convenience tools are helpers that Claude builds for its own use during a task that runs across multiple context windows. The typical one is a setup script, for example `init.sh`, that gracefully starts servers and runs the test suites and linters. A developer gets one by encouraging Claude in the prompt to create it. The benefit appears later: when Claude continues from a fresh context window, the script prevents repeated work.